Refunds and cancellations are highly sensitive support tasks where accuracy is crucial, in the view of CEO Chyngyz Dzhumanazarov. His company had tested several AI models with uneven outcomes, and he said Claude 3.5 Sonnet delivered the best accuracy. Together with the flexibility of deploying through Amazon Bedrock, that accuracy led his customer support automation company, Kodif, to choose Claude, as Anthropic's case study recounts.